`splitlines()` is all the parsing needed in the data filtering example for programmatic tool calling, the Claude API feature where Claude's code calls tools through code execution version `code_execution_20260120` or later. The Python code uses the plain text result of `fetch_logs` directly, keeps lines containing "ERROR", and prints only the count and the last 10 entries.

```python
server_id = "srv-01"
log_text = await fetch_logs({"server_id": server_id})
errors = [line for line in log_text.splitlines() if "ERROR" in line]
print(f"Found {len(errors)} errors")
for error in errors[-10:]:  # Only return last 10 errors
    print(error)
```